In the beta IP allowlist endpoints of the Claude Admin API, `enforcement.admin_access.type` is a response field that applies while the organization's allowlist is on. It reports where the people who manage the allowlist, such as admins or owners, can open the settings page to repair a bad write. The value `any_address` means from any address, provided the page is available to the organization; test that from outside the list before depending on it. The value `listed_addresses_only` means only from an address on the list.

```json
"enforcement": {
  "type": "enabled",
  "admin_access": { "type": "any_address" }
}
```